**Q: Which Go call gets the user usage report for an org? I guessed the item type would be `BetaAnalyticsUserUsageReportItem`, going by the endpoint name.**

The call is `client.Beta.Organization.Analytics.UserUsageReport.List`, a beta method in the Anthropic Go SDK, and its item type is `anthropic.BetaAnalyticsUsageUsersItem`, not the name you guessed. The method sends GET /v1/organizations/analytics/user_usage_report and takes a context plus an `anthropic.BetaOrganizationAnalyticsUserUsageReportListParams` query. Its return values are `*pagination.ReportPageCursor[anthropic.BetaAnalyticsUsageUsersItem]` and an error.

```go
// query is an anthropic.BetaOrganizationAnalyticsUserUsageReportListParams
page, err := client.Beta.Organization.Analytics.UserUsageReport.List(ctx, query)
```

The params type follows the resource name, `UserUsageReport`, while the item type reverses the order to `UsageUsers`.